**Q: A Claude skill generated my file. How does the Cookbook notebook save it to disk?**

The October 2025 Claude Cookbook notebook "Introduction to Claude Skills" uses Python helpers from its own `file_utils` module, which sits in the cookbook's `skills` directory rather than in the Anthropic SDK. Here `client` is your `Anthropic` client and `response` is the result of a `client.beta.messages.create()` call that used a skill:

```python
from file_utils import download_all_files, extract_file_ids, print_download_summary

file_ids = extract_file_ids(response)
if file_ids:
    results = download_all_files(client, response, output_dir="outputs", prefix="receipt_")
    print_download_summary(results)
else:
    print("No files found in response")
```

`extract_file_ids` pulls the file IDs from the response. `download_all_files` saves the files and returns results that each hold `success`, `output_path` and `size`. `print_download_summary` reports on those results. Downloading goes through the Files API, so the `files-api-2025-04-14` beta belongs in your `betas` list.